**Briefing: four checks during an scArches mapping run**

scArches maps a new single-cell dataset, the query, onto a pre-trained reference model. The guide `scarches_mapping.md`, in the scvi-tools skill of the bio-research plugin in Anthropic's knowledge-work-plugins repository, includes several points at which to inspect the work.

**Gene overlap, before mapping.** Matching query genes to the reference is labeled critical. The guide compares the two sets of gene names and then restricts the query to the reference genes. It notes that missing genes are filled with zeros automatically by `prepare_query_anndata`.

```python
reference_genes = reference_model.adata.var_names
common_genes = reference_genes.intersection(adata_query.var_names)
print(f"Overlap: {len(common_genes)}")
adata_query = adata_query[:, reference_genes].copy()
```

**Training history, after fine-tuning.** For the SCVI query model, `query_model`, the check is a plot made with `query_model.history['elbo_train'].plot()`.

**The embedding.** Once fine-tuning is done, `get_latent_representation()` places query cells in the same latent space as the reference. The result is saved under `X_scVI`, used to compute neighbors and drawn as a UMAP plot. In this code, `sc` is scanpy.

```python
adata_query.obsm["X_scVI"] = query_model.get_latent_representation()
sc.pp.neighbors(adata_query, use_rep="X_scVI")
sc.tl.umap(adata_query)
sc.pl.umap(adata_query, color=['cell_type', 'batch'])
```

**Prediction confidence, for label transfer.** When a scANVI reference supplies cell type labels, the guide reviews how the predicted types are distributed and what the mean confidence is. It counts cells with confidence below 0.5 as low confidence and builds a high-confidence subset from cells scoring at least 0.7.

```python
high_conf = adata_query[adata_query.obs['prediction_confidence'] >= 0.7].copy()
```